Material for a slide deck often lives somewhere else, for example in Notion, Confluence or Google Drive. When a person working in the Claude for PowerPoint add-in wants Claude to use that context, Claude can reach the platform directly, with the ability both to read from it and to write to it. The integrations that give Claude this two-way access are called connectors.